Whether members may have Claude attempt websites' CAPTCHAs and similar human checks in its browsers is governed by an organization setting. A change to it is recorded in the Claude Compliance API with boolean or null before and after values. Read a null `previous_value` as "not set for the organization, so the default was in effect" rather than as false. The record is an `updates` entry in a `ClaudeOrganizationSettingsUpdated` activity from `GET /v1/compliance/activities`, with the type `browser_captcha_attempts_enabled`:

```json
{
  "type": "browser_captcha_attempts_enabled",
  "current_value": false,
  "previous_value": null
}
```